"Picking the right model" is a session from Code with Claude London, listed on claude.com. Its subject is hands-on techniques for testing models and comparing them against your own use case. The stated aim is that you can make a confident call about which model to use each time a new release ships. The session's page on claude.com offers a recording to watch.